**Q: Our agreement went all the way through the process in Chamelio and everyone has signed. How do I get the final copy without leaving Claude?**

Ask Claude for it through the Chamelio connector. One of the connector's capabilities is getting download links for signed documents from completed workflows, so Claude can return a link to the signed document. Chamelio describes this capability for completed workflows. For tasks still in progress, the connector lets Claude show what step each one is waiting on and who is involved. The connector retrieves signed documents but does no signing itself: Chamelio's marketplace listing says it never approves, signs, edits or deletes contracts.